An engineer at a logistics company runs a freight-planning agent on a self-hosted Claude Managed Agents server. To keep the host lean, she plans to shrink every byte limit she can find to a few hundred kilobytes.

Two of those limits deserve care, because they can end a very long or large session permanently. They are `limits.max_event_read_bytes`, which caps how much of one thread's events the server loads into memory, and `limits.max_model_request_bytes`, which caps the messages in one model call.

If she moves either setting away from its default, the new value should be 1 MiB or more. Her planned values fall below that floor, so she should pick larger ones or keep the defaults: `0` (based on memory) for the first and `67108864` (64 MiB) for the second.